An admin monitoring activity through OpenTelemetry will receive no export for the cloud-run portion of a member's chat if the Claude Enterprise organization uses customer-managed encryption keys (CMEK). The chat itself is encrypted with the organization's key, whether it happens in a mobile app, in Claude Desktop, or on the web. Both points apply to chats in the unified Claude experience, which joins chat with Cowork.